**Q: As an org admin, can I get a heads-up before I lose a day of Claude API traces to a dead collector?**

Email notifications help with this. Admins of a Claude organization can receive an email when an OpenTelemetry destination's deliveries keep failing, and also when the API disables the destination. That matters because the API disables a destination after all deliveries fail for 24 hours or after a `3xx` redirect, and spans are dropped while it's disabled.

Configuration changes are covered too. Admins can be emailed when someone adds a destination, or changes where a destination sends data or what it sends. A destination here is the OTLP endpoint and credentials that the Claude API uses to export spans.